**Eleven skills for commercial contracts work**

Eleven skills are packaged for in-house contract workflows. Five have review in their names: review, review-proposals, vendor-agreement-review, nda-review and saas-msa-review. The other six are cold-start-interview, renewal-tracker, escalation-flagger, amendment-history, matter-workspace and stakeholder-summary. The renewal-tracker skill includes the file `references/renewal-register.yaml`. All eleven are found in the `skills/` folder of `commercial-legal`, the Commercial Counsel plugin in Anthropic's claude-for-legal GitHub repository.